A university librarian gets four requests in one morning. A master's student needs thesis background, a professor is drafting a grant proposal, a physician wants to know what the evidence says on a treatment question, and an industry R&D team is starting a systematic review. She is looking for one tool to suggest to all four.

The Claude marketplace listing for SciSpace names each of these jobs. It says the plugin is built for literature reviews, systematic reviews and meta-analyses, for background research for a thesis, dissertation or grant proposal, and for checking what the evidence says on a clinical or scientific question. It calls SciSpace useful for students, academics, clinicians and R&D teams.

Each person would add SciSpace to Claude, search papers by topic or research question, and add AI-generated columns to compare the studies found.